In Anthropic's Claude for Financial Advisors plugin, the alts-brief skill normally sends platform reads to `source-extract` subagents, and it lets Claude do a read inline, calling the platform's tools itself, in four cases only. The dispatch errors; it is refused because the concurrent-subagent limit is reached; it returns `CANNOT CALL`; or it has not come back by the time Claude would otherwise end its turn. The inline read uses the same platform, the tools found for it and the same schema, and its result enters the brief exactly as a block returned by a subagent would.